**Finding the id of a generated file in a chat**

Before requesting metadata for a file that the assistant produced through tool use, a Claude Compliance API client needs the file's id. Fetch the chat's messages first:

```
GET /v1/compliance/apps/chats/{claude_chat_id}/messages
```

Then read `chat_messages[].generated_files[].id` in that response. The string found there, for example 'claude_gen_file_abc123', is what fills the `claude_gen_file_id` path parameter in the follow-up request:

```
GET /v1/compliance/apps/chats/generated-files/{claude_gen_file_id}
```